Two recipes implement the sequence of finding bugs in a pull request, proving them with failing tests and patching them. The `pr_review_crew` notebook in the Claude Cookbooks does it with the Claude Agent SDK. Developers who want the same three steps built on Managed Agents have a second recipe, named "Unblocking Code Review with Claude Managed Agents".